Working alone is what a Claude Opus 5.5 lead at `medium` effort did in nearly every measured attempt, even though it could delegate freely. Across 280 physics attempts it never called for help; across 300 DRACO deep research attempts it did so in 5, and across 1,479 Humanity's Last Exam attempts in 13. Those counts are from runs without the time-matters sentence and elapsed-time clock. The setup is what Anthropic calls the team configuration on the Claude API: a lead with a tool for starting unlimited helpers of the same model, whose results largely reflect that one agent.